# Where the Claude Slack App Reads and Posts

The Claude app for Slack, installed as part of setting up Claude Tag, is active in two places: channels it has been added to and direct messages. A fresh install puts it in no channels at all. To read a channel's full history, Claude has to be added to that channel. Workspace search can still surface content from public channels, which is true of any app that holds the search scope.

Direct messages are open to everyone in the workspace. A member who opens one with Claude gets a welcome message, the introduction Claude posts the first time, even if that member has never linked a Claude account. The welcome message suggests public channels where Claude could be added.

Members have four ways to bring Claude into a channel:

- Run `/invite @Claude` in the channel.
- Select **Add to channel** on a channel that Claude suggests in a direct message.
- Select **Approve and post** on a message Claude drafted in a direct message for a public channel it isn't a member of. Claude then posts the message and joins that channel.
- Pick a channel in a weekly suggestion message.

The weekly suggestion message arrives about once a week as a direct message to the person who connected the workspace, and it lists public channels to consider. Its recipient can stop the suggestions from any of those messages. Claude chooses the channels it suggests by looking at public channel names, topics and purposes and by using public-channel search. It doesn't join a channel in order to evaluate it.

An @-mention gets a response from Claude, but a mention isn't the only trigger: Claude may also reply to other messages that it judges warrant one.